**What did Claude Code 2.1.176 change for session titles, the footer and Bedrock credentials?**

Session titles are now generated in the language of your conversation, and the `language` setting pins a specific language if you want a fixed one. For the footer, 2.1.176 added the `footerLinksRegexes` setting, which shows regex-matched link badges in the footer row and can be configured through user or managed settings. On Amazon Bedrock, credentials obtained from `awsCredentialExport` are cached until their `Expiration` value, replacing the earlier fixed cache period of 1 hour.